In Claude Managed Agents, the files `agents/<name>.md` and `environments/<name>.yaml` define an agent and the environment it runs in. The agent file starts with YAML frontmatter holding `name`, `model`, `tools`, `mcp_servers` and `skills`, and the Markdown body below the frontmatter is the system prompt. The environment file describes the sandbox, which several agents can share. Both files are version-controlled definitions, and the `ant` CLI syncs them with `ant apply` during setup, separately from the code that starts sessions.